**Q: Can my upload endpoint acknowledge right away and finish writing in the background? And how does my MCP server learn that an upload from Claude failed?**

Wait until the write is done. With the experimental `io.modelcontextprotocol/files` extension, the upload target (the URL that receives the bytes from Anthropic's servers) should respond with a `2xx` status only after the whole file is stored. Send the response uncompressed. Claude ignores the response body, and any other status fails the upload.

When an upload fails, your server receives no second tool call. For cleanup, delete the staged bytes after `requestState` expires. That is the string you issued with the upload request to match the two calls.